Drawing up a network diagram for a new deployment, a network administrator needs to know how much of the outside world the agent's confined workspace can call.

For the OpenShell quickstart for Claude Managed Agents, the count is six. The worker, `ant beta:worker run`, runs inside an NVIDIA OpenShell sandbox on the administrator's machine and reaches Anthropic through six routes on `api.anthropic.com`. Four of those routes concern the sandbox's own session. The other two concern work items in its own environment, the self-hosted work queue from which the host claims sessions.

The sandbox can reach no other host, because OpenShell denies network access that `policy.yaml` does not allow. On the diagram, the administrator can draw one destination host with six permitted routes, four for the session and two for work items.